A continuous-improvement lead is totalling machine stoppages and suspects that some entries are internally broken, such as a stop that finishes earlier than it began. She would like the bad rows marked before she adds anything up.

The consolidated dataset in the claude-for-manufacturing plugin has a column for this on every entity tab. `integrity_flags` is a list of named failures of the integrity checks defined in `join-keys.md`, a reference file of the `data-consolidate` skill. The contract names eight:

```
sign_convention
mixed_sign
end_before_start
duration_mismatch
ncr_part_differs
ncr_dated_before_wo
future_timestamp
units_conflict
```

The column is null when a row fails none of the checks. It is separate from `mismatch_class`, the integer from 1 to 8 that classifies join failures. She can filter her `downtime_events` rows on `integrity_flags` to see which ones carry a named failure.